**Q: I maintain a few services that call the Claude API from Python. How can I tell, from inside a running process, which release of Anthropic's SDK is loaded?**

Read the `__version__` attribute of the `anthropic` package:

```python
import anthropic

print(anthropic.__version__)
```

This reports the version of the Anthropic Python SDK being used at runtime. It's the check to run when you've upgraded but new features seem absent, since the environment is then likely still on an older release. The number also helps with the Claude API version: the SDK's requests use the API version that was current when its major version was released, and 2.0.0 is the first to use `2026-10-21`.